**Our system prompt includes the current time, rebuilt on each request. Since moving to Claude Fable 5.2, second turns fail with a 400 and retries never help. Why?**

The changing system prompt is the cause. On Claude Fable 5.2, a `thinking` block is valid only against the `system` prompt, `tools`, and messages that came ahead of it. The API verifies this with a prefix check. Your second request sends the first turn's thinking block back under a different `system` value, so the check fails and you get a 400 error. Resending an identical body contains the same mismatch and fails again.

Since your code builds the `messages` array, freeze `system` and `tools` for the whole session and make the history append-only: add new messages at the end and leave earlier ones as they were.